**Study note: where Claude Enterprise connector rules add up and where they restrict**

Connector permissions on Enterprise custom roles govern connected apps such as Google Drive for members whose role is "Custom." A common mistake is to assume one rule, "strictest wins," holds throughout. The direction depends on the layer.

Start with the vocabulary. The Connectors tab of a role assigns Always allow, Always ask, or Blocked to all connectors, to one connector, or to one tool. Setting a connector to Custom opens its tools for individual settings. The two ends of the scale are far apart: Always allow makes tools available and permits members to skip per-call confirmation by choosing "Always allow" themselves, while Blocked hides the connector or tool so that Claude can neither see nor call it.

Evaluation runs through four layers in order:

1. The role grant.
2. The combination across the member's roles.
3. The organization-wide tool policy.
4. The member's own setting.

Layer 2 is permissive. When groups give a member several custom roles, each tool takes its most permissive grant, the same additive behavior that capabilities have. Adding a second role that blocks a tool therefore removes nothing if the first role still allows it. Layer 3 reverses direction and applies the stricter of grant and policy, and layer 4 offers only the choices left under that result.

Two products add checks. In Claude Code, connector permissions and Managed Settings policies compose by most-restrictive, so a call goes through without a prompt only when both allow the tool. In Claude Cowork, connector tools that can write face an additional approval gate beyond the role's connector permissions.